**Fish is my shell, and CLIs tend to forget it exists. Did `ant` leave it out of tab completion too?**

Fish is supported. The `ant` CLI for the Claude API ships completion scripts for four shells: bash, zsh, fish and PowerShell. You generate one with `ant @completion` plus the shell's name, which is `bash`, `zsh`, `fish` or `pwsh`. For fish, write the generated script into your completions folder:

```bash
ant @completion fish > ~/.config/fish/completions/ant.fish
```

Should you also use PowerShell, its shell name in this command is `pwsh`, and `@completion` is wrapped in single quotes there, as in `ant '@completion' pwsh`.